**Gaps and reorders in thinking history**

A gap (a thinking block deleted from the middle of the history) and a reorder (thinking blocks sent in a different sequence) are two changes the Claude API's preserved-thinking check rejects. That check applies on models such as Claude Sonnet 5.5 and Claude Mythos 5.2, where each block's `signature` is verified when the transcript is sent back. The damage spreads forward: the block after the gap fails, and so does every block later than that one.